Two nearly identical agent definitions sit in the repository of a website-testing product, one meant to run its model calls in the US and one meant to run them anywhere. Every prompt edit has to be made twice, and the copies have drifted apart.

Claude Managed Agents, on the Claude API or Claude Platform on AWS, makes the duplicate unnecessary. Its data residency control is `inference_geo`, which sets where model inference runs and accepts `"us"` or `"global"`. The developer pins a value in the agent's model configuration, and that geography serves model requests for the sessions running the agent. When one session needs the other geography, the developer overrides the pin at session creation, and the override applies to that session.

An agent pinned to `"us"` has its sessions' model requests priced at 1.1x the standard rate.